**Decision guide: which EFS path fits your offering?**

Use this guide if you serve Claude to customers and are approved to offer Enterprise Frontier Safeguards (EFS, in beta for customer traffic), which stores safety data in a bucket that you or your customer holds. Finish the one-time organization setup first: terms accepted, bucket connected, workspaces created. Then settle whether your offering is promptable (end users can send open-ended prompts and get open-ended output) and who holds the key and bucket.

The paths refer to user profiles. A user profile is an API record that lets Anthropic distinguish one customer's or application's requests from yours and from other customers'.

**Promptable, and you hold the key and bucket.** Eligibility is required for every customer. Onboard them one at a time by getting each customer's user profile approved.

**Not promptable, and you hold the key and bucket.** On Claude Platform, no customer goes through an eligibility check, and a single user profile serves your whole application. That answer doesn't automatically carry over to a cloud platform. There, and Claude Platform on AWS counts as one, ask your account team before going further.

**The customer holds the key and bucket.** Promptability makes no difference here, since this customer has to be eligible either way. Onboard the customer as far as Anthropic's approval, and set up their bucket and key after that.

One limit applies to resellers. When a customer of yours serves Claude onward to customers of their own, those downstream customers cannot receive EFS through you.